A line such as `(pass) /tally reports the tool calls the mod has seen [22.87ms]` tells you that a named test for a Claude Code mod succeeded. Below it come totals like `1 pass` and `0 fail`, and a closing line such as `Ran 1 test across 1 file.` Expect the timings to change from one run to the next. This report is what `claude plugin test` writes to your shell.